**`rbac_groups` mode for Claude Code managed settings**

`rbac_groups` is the mode in which an organization serves Claude Code managed settings according to RBAC Group membership. Each member receives the settings of the first group in `rbac_group_order` that they belong to, where `rbac_group_order` lists the groups with settings from highest precedence down. A member who is in none of those groups receives the default settings, or no settings at all if no default is set. The mode is reported by the Claude Code Managed Settings API, a beta for Claude Enterprise organizations only.